**Scope of an `anthropic.<resources>.<method>` span**

An `anthropic.<resources>.<method>` span, the OpenTelemetry span that the Anthropic SDK emits for methods such as `anthropic.models.list`, covers its whole request, including retries. It also carries each attribute that the Claude API's span of the same name has, provided the SDK has the value. Pagination is treated differently from retries: the request for each later page of a list has a span of its own.